**Creating a starter `CLAUDE.md` for a project**

A project that is new to Claude Code can get its `CLAUDE.md` guide from the `/init` command. People who also want to be led through hooks, skills, and personal memory files can set `CLAUDE_CODE_NEW_INIT=1` to get an interactive version of that setup. Existing Google Gemini CLI or OpenAI Codex configuration is handled along the way: if `/init` detects it, the command proposes carrying it into Claude Code with `/import`.